# Interface review: options an internal wrapper should expose for Claude Opus 5.6

An internal library that wraps the Messages API often exposes switches that suited earlier models. This review goes through five such options and says how each fares on Claude Opus 5.6 (`claude-opus-5-6`).

**A thinking on/off switch: replace it.** Adaptive thinking is on for Claude Opus 5.6 whether the wrapper omits `thinking` (`Thinking` in C# and Go) or sends the type `"adaptive"`. The useful option is an effort level passed through as `output_config.effort`, restricted to `low`, `medium`, `high`, `xhigh` and `max`. The model's default is `medium`.

**A "start the reply with this text" option: remove it.** Such an option appends an assistant turn to the end of `messages` (`Messages` in C# and Go). That is a prefill, and Claude Opus 5.6 can reject it with a 400 error.

**Sampling controls: remove them.** The wrapper should not send `temperature`, `top_p` or `top_k` to Claude Opus 5.6, including values that it fills in on the caller's behalf.

**A free-text advisor model name: validate it.** The advisor tool is in beta and takes only supported advisors. With Claude Opus 5.6, the API rejects any Sonnet model, any Haiku model, and Opus models before Claude Opus 5. An advisor setting left on Claude Opus 4.8 or Claude Sonnet 5.6 would fail.

**A shared fallback list: check each entry.** The beta `fallbacks` list (`Fallbacks` in C# and Go) may hold only permitted fallback models. An entry outside that set can make the request return a 400 error.